**`inferenceModels` in Claude Desktop on third-party (3P)**

`inferenceModels` is the configuration key that lists the models offered by the model picker in Claude Desktop on third-party (3P). Every entry has to carry the exact model ID that the deployment's provider expects, and that ID differs between providers. An Amazon Bedrock deployment would use an ID such as this one:

```json
{
  "inferenceModels": ["us.anthropic.claude-sonnet-5"]
}
```

For Google Cloud's Agent Platform, the corresponding entry is written `claude-sonnet-5`.